Suppose a web endpoint receives the signal that a session run has started in a self-hosted Claude Managed Agents environment, then services the whole work queue before it sends a response. The delivery would time out first, since session runs outlast webhook deliveries. The fix has three parts: reply to the webhook without waiting for the work, move queue processing into background work, and stop the process from exiting while that work is unfinished. Stated as a rule, the queue drain is never awaited inside the HTTP handler.